**Q: We accepted the Enterprise Frontier Safeguards terms last month and plan to link another organization in the Verification Portal. It missed the acceptance, so it avoids the Compliance API, right?**

That assumption isn't safe. An organization linked to your Verification Portal profile after you accept can get the Compliance API too. With Enterprise Frontier Safeguards (EFS, in beta), accepting the terms turns the Compliance API on and it begins recording activity. In a Claude Console organization that has EFS, you can't turn it off yourself.

The spread does have a boundary. When a Claude Console organization has a parent organization, the Compliance API doesn't extend to that parent or to the other organizations under it.